pdfimages is a command-line tool from poppler-utils that extracts all the images in a PDF. Anthropic's pdf skill, found in the anthropics/skills repository on GitHub, runs it with the `-j` flag, an input file and an output prefix. The images are saved as output_prefix-000.jpg, output_prefix-001.jpg and so on.

```bash
pdfimages -j input.pdf output_prefix
```